# How to Set Up Claude's Blender Connector in Claude Desktop

Claude Desktop and Blender each need one piece before they can communicate: a connector on the Claude side and an add-on on the Blender side. You do those two parts once. The third part, starting the connection from inside Blender, you repeat every time you work.

## One-time part 1: add the connector

1. In Claude Desktop, browse connectors.
2. Search for Blender.
3. Add it.

The connector is not enough without the add-on, so continue to the next part.

## One-time part 2: install the add-on

1. Open the Blender MCP Server page in a browser and keep it next to your Blender window. MCP stands for Model Context Protocol, the open standard the connector is built on.
2. Drag the install link from the page into the Blender window. Blender asks whether to add the lab extension repository. Allow it.
3. Drag the same link into Blender again. The second drag is the one that installs the add-on.

When a newer version of the add-on becomes available, Blender tells you in its status bar.

## Every time you work: start the connection

1. Open your Blender project.
2. Go to Edit > Preferences > Add-ons.
3. Find the BlenderMCP tab and enable it or click 'start MCP server'.

With the connection started, you can ask Claude about the scene that is open in Blender.